**A conversation about a Claude API estimate that missed the invoice**

Noor had priced her team's tutoring chatbot by taking one typical request and multiplying it by monthly volume. Tomas asked whether she had compared the total with last month's bill.

"I did, and the bill is well above my number," she said.

"That comparison is the right sanity check for any estimated baseline," Tomas replied. "A gap like yours usually points to multi-turn history. Your sample was one turn, and real tutoring sessions keep accumulating messages."

Noor wondered whether her per-token prices might be off too. She had been unable to load the Pricing page that morning.

"Our organization has Usage and Cost Analytics API access, so we can work out what we really paid. Pull `GET /v1/organizations/analytics/cost` and `GET /v1/organizations/analytics/usage` for the same period, leave out the `priority` tier rows because their token cost shows as zero, and divide spend by the matching token counts. That gives effective realized rates."

She began typing a range that ran from the first of the month in her local time up to the current minute.

"Change both ends," he said. "Each should sit on a UTC midnight. Then look at the `data_refreshed_at` each endpoint returned. Your `ending_at` can equal the earlier of the two or come before it, but it can't go past it."

The first figure on her screen was 91500, and she flinched.

"Cents," Tomas said. "The `/cost` amounts are all in cents. That row is $915."